A wedding seating-chart tool runs on Claude Sonnet 5.6, the model offering the best combination of speed and intelligence. Small dinners work at the default setting, but 300-guest receptions with many constraints come out flawed, and the developer is tempted to jump straight to the highest level.

Claude Sonnet 5.6 supports all five levels of the effort parameter: `low`, `medium`, `high`, `xhigh` and `max`. When `medium`, the default, isn't enough, try `high` and `xhigh` first. On this model `max` can use many more tokens for no gain. In the Python SDK, the first step up on a Messages API request is:

```python
output_config={"effort": "high"}
```

Going the other way has a cost too: at `low`, Claude Sonnet 5.6 uses fewer tokens but checks its work less.